**Q: I just installed Claude Code and it's asking how I want to log in. My company pays for a Team plan, so which option do I pick?**

Pick "Claude account with subscription". The full sign-in for a Team or Enterprise account starts in your terminal, where you open a session:

```
claude
```

During setup or first use, Claude Code prompts you for a login method. Selecting "Claude account with subscription" routes you to an OAuth prompt, which is the authorization screen for your account. There you select your Team or Enterprise plan and click "Authorize", and the subscription is then linked to Claude Code. If Claude Code is already logged in with another account, run `/login` to choose a different login method.